Picture a program that has just received a reply from Claude and must choose between calling the Messages API again and finishing. When Claude has called a tool and stopped, the reply is marked `"tool_use"`, and one more request is due. When the reply is marked `"end_turn"`, the tool loop has run its course. Both markers are values of the response field `stop_reason`. More values exist for that field, which means that a reply lacking `"tool_use"` is not automatically an `"end_turn"` reply.